**I've triple-checked the URL and the Claude Academy enrollments endpoint still returns 404. What else could it be?**

Two conditions make `GET /v1/organizations/academy/enrollments` answer with a 404. The errors are identical, so the response won't tell you which applies and you need to check both.

The first is a key for a parent organization. You can fix that by using a key created in claude.ai within the specific organization whose enrollments you want to read.

The second is that your organization has HIPAA readiness enabled. There's no solution in that case, because the endpoint isn't available to such an organization.

Confirm where the key was created, and find out whether HIPAA readiness is on before you spend time creating new keys.